**`shutdown_timeout: 30s`, the one line that differs between proxy configs**

`shutdown_timeout: 30s` appears in the programmatic-access example of `config/mcp-proxy.yaml` for MCP tunnels on Claude Platform (research preview) and is absent from the manual example. Everything else matches across the two Docker Compose install paths: the listen address, log level, tunnel domain, TLS file paths and routes. The programmatic version reads:

```yaml
listen_addr: ":8080"
log_level: info
shutdown_timeout: 30s
tunnel_domain: ${TUNNEL_DOMAIN}
tls:
  cert_file: /data/tls.crt
  key_file: /data/tls.key
routes:
  echo: http://hello-mcp:9000
```